**Export button pattern for an MCP App**

The export button pattern around `app.downloadFile` (`@modelcontextprotocol/ext-apps` 1.1.2 or later) has three parts. The click handler is attached only where Claude offers downloads, and the button is removed elsewhere. A `waiting` flag ignores clicks during a pending request. A `try`/`catch` picks the status message. The view's HTML needs `<button id="export">` and an element with `id="status"`.

```ts
import { App } from "@modelcontextprotocol/ext-apps";

const app = new App({ name: "Shopping list", version: "1.0.0" });
await app.connect();

const button = document.querySelector("#export");
const status = document.querySelector("#status");

if (app.getHostCapabilities()?.downloadFile) {
  let waiting = false;
  button?.addEventListener("click", async () => {
    if (waiting) {
      return;
    }
    waiting = true;
    let message = "Download started.";
    try {
      const { isError } = await app.downloadFile(
        {
          contents: [
            {
              type: "resource",
              resource: {
                uri: "file:///shopping-list.csv",
                mimeType: "text/csv",
                text: "item,quantity\nmilk,2\n"
              }
            }
          ]
        },
        { timeout: 600_000 }
      );
      if (isError) {
        message = "The download didn't finish.";
      }
    } catch {
      message = "The download couldn't be confirmed.";
    }
    waiting = false;
    if (status) {
      status.textContent = message;
    }
  });
} else {
  button?.remove();
}
```